**`trace_id` and `span_id` on Claude Code events**

`trace_id` and `span_id` values on a Claude Code OTLP (OpenTelemetry Protocol) event log record join that event to the calling application's trace. Each record carries them in Agent SDK and `claude -p` sessions where `TRACEPARENT`, the W3C trace context variable, is set in Claude Code's environment. This holds even when the traces exporter of the beta tracing feature isn't configured. A logging backend can use the values to correlate events with the rest of the trace.